# How to Turn On the PubMed Connector in Claude and Claude Code

The PubMed connector gives Claude access to biomedical research articles and clinical studies. It is free for all Claude users, and PubMed itself is a free public resource from the U.S. National Library of Medicine. The steps depend on your role and on where you want to work.

## If you own a Team or Enterprise organization

1. Go to Admin settings > Connectors.
2. Click "Browse connectors".
3. Click "PubMed".
4. Click "Add to your team".

## If you are an individual Claude user

1. Go to Settings > Connectors.
2. Find "PubMed".
3. Click "Connect".

## If you work in Claude Code

Claude Code picks up the connector from your Claude account, so the connection in Claude comes first.

1. Connect PubMed in Claude with the steps above.
2. Sign in to Claude Code with that same Claude account. Run `/login` if you need to switch accounts.
3. Restart Claude Code.
4. Run `/mcp` and look for the connector in the claude.ai section of the list.
5. If it isn't shown, select "Show unused connectors" at the end of that section.

After setup, try a search prompt such as "Find recent studies about immunotherapy for melanoma" or "Show me research on CRISPR gene editing from the last month."